A deputy general counsel returns from leave to a construction firm where a colleague evaluated a subcontractor's claim letter on the shared workstation. He needs to find both the analysis and the letter it was based on.

If the colleague used the `/demand-received` skill from the litigation-legal plugin in Anthropic's claude-for-legal repository, both belong in one folder named for the demand's slug, its short identifier. The skill tells Claude to write the triage to `triage.md` and to copy or link the incoming letter beside it:

```
~/.claude/plugins/config/claude-for-legal/litigation-legal/inbound/[slug]/triage.md
~/.claude/plugins/config/claude-for-legal/litigation-legal/inbound/[slug]/incoming.[ext]
```

Here `[slug]` stands for the folder name and `[ext]` for the letter's file extension. Because the skill allows either copying or linking, `incoming.[ext]` may be a copy of the letter or a link to it.